After adapting an agent demo, Amara has a frontend whose build writes to a folder with a different name from the default, and she needs to know what the deployment step will look for. In the archived repository anthropics/riv2025-long-horizon-coding-agent-demo, `BUILD_PLAN_TEMPLATE.md` describes two workflows with separate jobs. `deploy-preview.yml` deploys the frontend to S3 + CloudFront. `deploy-infrastructure.yml` runs `cdk deploy` for the backend resources.

Her question concerns the first one. `deploy-preview.yml` expects a `dist/` folder from the frontend build, the output that the template's example describes as "npm run build in frontend/ produces dist/". When the build output differs, the template says to update the find pattern in that workflow. Amara can either keep the build producing `dist/` or edit that pattern in `deploy-preview.yml` to match her folder.